`x-api-key` and `anthropic-version` are the two headers sent with a request for effective organization settings in Anthropic's Compliance API. The first carries a Compliance Access Key that holds the `read:compliance_org_data` scope, and the second is set to `2026-10-21`. If the key lacks that scope, the answer is 403 Forbidden. In cURL, with a linked organization's UUID in the path:

```bash
curl --fail-with-body -sS \
  "https://api.anthropic.com/v1/compliance/organizations/91012d09-e48b-438e-a489-1bebfd8fa6f9/settings" \
  -H "x-api-key: $ANTHROPIC_COMPLIANCE_ACCESS_KEY" \
  -H "anthropic-version: 2026-10-21"
```